A scheduler has the machining for an order fitted neatly into next week, then remembers the parts must go out to another company for hardening before they can ship. He wants quotes to reflect that step properly.

In the quote-build skill of Anthropic's Claude for Manufacturing plugin, this belongs on the outside processing line, which covers heat treat, plating or coating done by a vendor. The line cites the vendor's price and the date of that price, and it notes the lead time the work adds. The skill asks for the lead time because outside processing, rather than the machining, is frequently the constraint on the promised date. Outside processing is one of seven lines in the skill's cost buildup, each shown with its source and its assumption.